**Estimating effort here. If we write our own self-hosted Claude Managed Agents worker against the raw API, is it just a loop that fetches jobs?**

Budget for more than that. A custom worker (beta) calls the Environments Work endpoints directly and inherits the duties of the SDK workers. Those include acknowledging each work item, sending heartbeats, downloading the agent's skills, running the tool calls that the session's permission policy allows, returning their results, and stopping the item at the end. The list isn't exhaustive.

To size the job, read the existing worker code, which is the reference for writing one:

- `anthropic-sdk-python`: `src/anthropic/lib/environments`
- `anthropic-sdk-typescript`: `src/lib/environments`
- `anthropic-sdk-go`: `lib/environments`

All three repositories are under `github.com/anthropics`. What you gain from the extra work is more control than the CLI and SDK workers offer.